**When Claude Code's fast mode default changed to Opus 4.7**

Fast mode in Claude Code defaulted to Opus 4.6 until version 2.1.142, which switched that default to Opus 4.7. The same version dropped one environment variable whose name mentions both fast mode and the newer model: `CLAUDE_CODE_ENABLE_OPUS_4_7_FAST_MODE`. Anyone who finds that variable in older setup instructions is looking at something that v2.1.142 removed.